A script at a comic-book marketplace rejects any AWS permission missing from the published "IAM actions for Claude Platform on AWS" page. It now blocks a policy for the listing assistant's storage setup.

The script needs an exception. Setting up Enterprise Frontier Safeguards (EFS, in beta) on Claude Platform on AWS with a custom policy takes ten `aws-external-anthropic` actions on `Resource: "*"`, even if that page doesn't list them:

- Storage: `RegisterAccountExternalStorage`, `ActivateAccountExternalStorage`, `GetAccountExternalStorage`, `ListAccountExternalStorages`, `UpdateAccountExternalStorage`, `DeregisterAccountExternalStorage`
- Programs: `GetAccountPrograms`
- Policy for new workspaces: `GetAccountWorkspacePolicy`, `UpdateAccountWorkspacePolicy`
- Compliance API setting: `UpdateComplianceSettings`

The page does list the other actions for adding cloud resources and turning on EFS: `AssumeConsole`, `CreateWorkspace`, `ListWorkspaces`, `GetWorkspace`, `UpdateWorkspace`, `RegisterKey`, `ListKeys` and `GetKey`.